An engineer on a library catalog bot notices several outgoing Claude API calls for a single patron question. She expected one and suspects a bug in her loop:

```python
from anthropic import Anthropic, beta_tool

client = Anthropic()


@beta_tool
def find_shelf(title: str) -> str:
    """Find a book's shelf.

    Args:
        title: The book title
    """
    return "Shelf B2"


runner = client.beta.messages.tool_runner(
    max_tokens=1024,
    model="claude-opus-5-6",
    tools=[find_shelf],
    messages=[{"role": "user", "content": "Where is Middlemarch?"}],
)
for message in runner:
    print(message)
```

This pattern matches how the tool runner works in the Anthropic Python SDK. The beta-namespace helper `client.beta.messages.tool_runner` sends an API request on every iteration. When a response includes a call to one of the tools it was given, such as `find_shelf`, the runner executes that function. The result goes back to the model in the next iteration, which is another request. A question that triggers a lookup therefore spans more than one call.